A procurement lead at a logistics company has been asked whether her engineers can use Anthropic's models without leaving the cloud the company already runs on. The company's applications live on Azure, and she has a rule against building on anything still labelled a preview.

Anthropic announced that Claude models are now generally available in Microsoft Foundry, hosted on Azure. For her, this means Claude is offered to Azure customers as a generally available service, running in the company's own Azure environment.

To begin, her engineers can open Claude in Microsoft Foundry or read the documentation. At general availability, the first models offered were Claude Opus 4.8 and Claude Haiku 4.5, reached through the Messages API.